**`TasksMax` on a Claude Code runner's systemd unit**

`TasksMax`, set on the runner's unit, determines `pids.max` (the file holding a cgroup's process limit) for a Claude Code self-hosted runner under systemd. It applies to one unit and counts threads as well as processes. If you leave it unset, systemd applies `DefaultTasksMax`, whose default is 15% of the lowest of three values: `kernel.pid_max`, `kernel.threads-max`, and the root cgroup's `pids.max`. Runners execute Claude Code cloud sessions in self-hosted environments, which are in public beta on Team and Enterprise plans.